For Google-signed tokens, the `match` block of an Anthropic federation rule should be locked to the narrowest scope the use case permits. That block governs which Google Cloud workloads can exchange identity tokens for Claude API access through Workload Identity Federation (WIF). Four controls narrow it:

- `claims.sub` holds the full numeric unique ID, and `subject_prefix` is never used.
- `claims.email` adds the readable service account address.
- `audience` equals the exact value requested from the metadata server.
- A `condition` such as `claims.google.compute_engine.project_id == "my-project"` pins the project on GKE, for `format=full` tokens.